**Q: So here's my situation: the Zoom UI comes up fine in my Linux app using the Meeting SDK, everything looks normal, but it never actually gets into the meeting. Where do I look?**

Look at what you're passing to the join or start call. The decision tree in the Meeting SDK Linux preflight runbook, from the Zoom plugin for Claude in Anthropic's knowledge-work-plugins repository, says that when the UI loads but cannot join, the likely cause is a wrong role, ZAK or password field, or invalid meeting data. A ZAK is the credential that host start flows use when needed. The meeting identifiers the runbook lists are `meetingNumber` and the password.